"How to transform work with Claude for Excel and Claude for PowerPoint" is an Anthropic webinar available on demand. It shows how Claude is used inside Excel and PowerPoint, and it includes customers from leading financial firms who speak about their work with Claude. The featured speakers are Endri Mani, Managing Director & Head of Commercial Innovation at RBC Capital Markets, and Mikkel Krenchel, SVP and Co-Head of Generative AI Business Strategy and Transformation at D.E. Shaw.